Overnight, a property-management firm's agent works through maintenance tickets on Claude Managed Agents, and the owner wants a lid on what it spends. The developer remembers that Messages API requests can carry a token allowance with a countdown, and he goes looking for the same setting in his agent.

That allowance is a task budget, and Claude Managed Agents does not offer it. Task budgets are a beta feature of the Messages API, set in `output_config.task_budget` with the header `task-budgets-2026-03-13` on a supported model, and they are only advisory. For capping spend in Managed Agents, the feature to use is session budgets. The units differ too: a task budget counts tokens, whereas a Managed Agents budget amount is given in cents, so "500" means $5.